**Ported my message reader to AWS and the reads fail**

*I moved our Safety Cases tooling to Claude Platform on AWS. The old code adds `anthropic-user-profile-id` to some message reads, and those now fail. Is the ID format different there?*

The format isn't the issue: the header itself is. On Claude Platform on AWS and Claude Models on Google Cloud (Anthropic managed), any Safety Cases API (beta) message read that sends `anthropic-user-profile-id` fails, so remove it from all of them.

Dropping the header won't make user-profile messages readable, because these platforms can't read such messages through the API. For those, use the Transcript file in the workspace's Case bucket, if there is one. The per-message use of the header applies only on Claude Platform, with a key that can read user-profile messages.